Two tools, `clerk_sdk_snippet` and `list_clerk_sdk_snippets`, make up the complete tool list of one plugin in the Claude marketplace. The first name ends in the singular "snippet", while the second begins with "list" and ends in the plural "snippets". Both belong to the Clerk plugin, listed at claude.com/marketplace/plugins/clerk, which is offered for adding authentication, organizations and billing to an app.